To have the model write and run a workflow of parallel subagents for each substantive task, with no request for permission beforehand, a developer using the Claude API states that rule in the description of the orchestration tool. The rule is conditional: it holds while the session's orchestration mode, the switch that makes fan-out the default, is on. Permission given ahead of time in this way is called standing consent.